When a project sits on a dev box, a cloud VM, or another machine that you reach with `ssh`, Claude Code gives you two ways to work on it. One is to run the CLI directly on that machine. The other begins in Claude Desktop: after adding an SSH connection, you open the **Code** tab, start a session, and select the remote machine, where Claude then runs. This second approach is called an SSH session, and it also suits tasks that can go on after your laptop is closed.